**Q: My streamed Claude API response goes quiet right after Claude decides to load a webpage. I assumed streaming was broken with web fetch. Should I switch to non-streaming requests?**

There is no need to switch, because that silence is expected. The web fetch tool, which retrieves the full content of webpages and PDFs, works with streaming on the Messages API, and its events arrive in the same stream as the rest of the response.

The stream first delivers Claude's fetch call and the URL it wants. It then pauses while the content is being retrieved. Once the fetch finishes, the result comes through as a `web_fetch_tool_result` block and Claude's response carries on. A gap between the URL and the result therefore reflects the retrieval itself.